**Quick one: I want to test live previews on a single Managed Agents thread from my terminal. Is that supported, and is there a catch?**

It's supported. Claude Managed Agents accepts the `event_deltas[]` live-preview parameter on both of its stream endpoints:

- the session-level stream, `GET /v1/sessions/{id}/events/stream`
- the stream of an individual session thread, `GET /v1/sessions/{sid}/threads/{tid}/stream`

The catch is the square brackets. A bare `[]` is a glob pattern in a shell, so either wrap the whole URL in quotes or percent-encode the brackets as `%5B%5D`:

```
/v1/sessions/{sid}/threads/{tid}/stream?event_deltas%5B%5D=agent.message
```

Also send the managed-agents beta header. The thread endpoints are beta-gated and return a 404 without it.